**A short retry after an oversized paste in Claude Code**

You paste too much text into Claude Code, get `Prompt is too long`, and follow up with a brief retry. The right move here is `/clear`, which starts fresh. The content Claude Code would carry forward contains no reply from the model and amounts to fewer than roughly 1,000 tokens written by you. When both conditions hold, Claude Code does not attempt the fallback summarizing it otherwise uses when no whole exchange can be summarized, the last-resort form of automatic compaction.